No Anthropic SDK is installed in a greenhouse-monitoring service, which posts raw HTTP to a Claude Managed Agents session. Its developer wants the Claude API's OpenTelemetry spans nested under the service's own traces. The API reads trace context from the W3C `traceparent` header, so the Python code copies the current span's context into the request headers before sending:

```python
import os
import httpx2
from opentelemetry.trace.propagation.tracecontext import TraceContextTextMapPropagator

headers = {
    "x-api-key": os.environ["ANTHROPIC_API_KEY"],
    "anthropic-version": "2026-10-21",
    "anthropic-beta": "managed-agents-2026-04-01",
    "content-type": "application/json",
}
TraceContextTextMapPropagator().inject(headers)

httpx2.post(
    f"https://api.anthropic.com/v1/sessions/{os.environ['SESSION_ID']}/events",
    headers=headers,
    json={
        "events": [
            {
                "type": "user.message",
                "content": [{"type": "text", "text": "Review overnight humidity"}],
            },
        ],
    },
)
```

`inject` copies the active span's context, so this code runs inside one of the service's spans. The same technique applies when creating a session. If the header's sampled flag is off, the API doesn't emit the request's span or the spans under it.